Restarting Claude Code's self-hosted Agent Proxy doesn't help when the Agent Proxy key is missing or the `run` command is mistyped. `claude self-hosted-agent-proxy run` reports refusals of this kind with exit status 78. A download that fails, or a certificate authority (CA) file that the proxy can't load, falls in the catch-all group of other startup failures, and for those the command exits with status 1. Missing or invalid settings have a separate status, 2.